**Q: I've been reading through `differentiation.json` in the `k12-lesson-differentiation` skill. It looks like each `t1`, `t2` key is a single math task with both a teacher version and a student version. Is that correct?**

Correct. In the math mapping of Anthropic's `k12-lesson-differentiation` skill (GitHub repository anthropics/k12-teacher-skills), the keys `shared.t1` through `tN` hold the core problem set shared by all tiers (below, at and above grade level), with one task per key. Each task is faceted, meaning it has one part for each audience:

```
{teacher: "the difficulty and what to watch for, as a plain sentence", student: <the problem>}
```

The teacher facet is a plain sentence on the task's difficulty and what to watch for. The student facet is the problem itself. Worksheets pull these problems by key, which keeps the problem text identical on all three tiers.